An instructor preparing a workshop wants a checklist of what each attendee must set up before putting the research agent in the cloud, including how the agent gets its API key.

For the Modal deployment of the research agent in Anthropic's claude-cookbooks repository, there are three prerequisite commands:

```bash
pip install modal
modal setup            # opens a browser to authenticate
modal secret create anthropic ANTHROPIC_API_KEY="$ANTHROPIC_API_KEY"
```

The first installs the `modal` Python package. The second, `modal setup`, opens a browser so the attendee can authenticate with Modal. The third creates a Modal secret named `anthropic` and stores the key in it under `ANTHROPIC_API_KEY`, taking the value from the attendee's shell variable of the same name. The agent image lists `ANTHROPIC_API_KEY` as its required environment variable.